Every term, a clinic director watches one group of students leave with open cases while a new group arrives knowing nothing about them. He also wants one place to see student work that is waiting for his sign-off.

Three commands in the legal-clinic plugin of Anthropic's Claude for Legal cover that cycle. At the start of term, `/legal-clinic:ramp` onboards students for the semester and includes practice exercises. At the end, `/legal-clinic:semester-handoff` writes end-of-semester case handoff memos. For the work in between, `/legal-clinic:supervisor-review-queue` is the professor's review queue. The queue comes with a condition: it applies if the clinic has formal supervision. Supervision style is among the things the professor describes in `/legal-clinic:cold-start-interview`, the plugin's setup command.